**Choosing between thinking off and flexible effort**

On Claude models that limit effort when thinking is off, the remedy for a 400 effort error depends on what matters more. Keeping thinking off means using one `output_config.effort` level for the whole conversation, no higher than `high`. Wanting a higher level, or different levels on different turns, means letting the model think: leave `thinking` out of the Claude API request (`Thinking` in the C# and Go SDKs) or send type `adaptive`. Avoid `"enabled"`, which these models refuse.